**Q: Rather than passing `-y` blindly to `claude plugin update`, can I approve only the exact install command I reviewed?**

Yes, with `--accept-command <sha256>`, which requires Claude Code v2.1.271 or later. When a `--json` run displays a marketplace-declared command without running it, the `failed` result carries a `shownCommand` object holding the command and its `sha256`. Review the command, then re-run with that value:

```bash
claude plugin update formatter@my-marketplace --json
claude plugin update formatter@my-marketplace --accept-command <sha256>
```

The flag replaces `-y` and can't be combined with it. Use it from your own terminal, because it has no effect inside a Claude Code session. If the command, plugin, or marketplace catalog changed since it was displayed, Claude Code doesn't accept the hash and shows the command again.